**There's a ScheduleMeetings group in the Zoom Revenue Accelerator API, so I assumed I could book meetings through it. Can I?**

That tag offers no operation for creating a meeting. In the Revenue Accelerator API reference of the Zoom plugin (anthropics/knowledge-work-plugins), ScheduleMeetings contains a single operation, and it only reads:

```
GET /zra/scheduled
```

The call lists scheduled meetings. Its operation ID is `Listallscheduledmeetings`, written with one capital letter at the start and lowercase after that. With one operation, ScheduleMeetings is the smallest of the API's 6 tags, and it has no deprecated `/iq/` version listed beside it.